A network engineer at a transportation agency is tracing why Claude can read a colleague's Outlook mail although no Microsoft host appears in the agency's **Allowed network hosts** list. She had assumed that everything Claude does passes through the sandbox, the local virtual machine where Claude Desktop runs shell commands and model-written code for Chat and Cowork.

In Claude Desktop on Claude for Government, connectors take a different path. The desktop application calls them itself, outside the sandbox. Both the built-in Microsoft 365 connector and the connectors that an administrator adds call their endpoints directly from the user's device, through the system proxy where one is configured. The **Allowed network hosts** egress allowlist does not govern connector traffic. To follow these calls, she looks at traffic leaving the workstation and, on devices with a system proxy configured, at that proxy.